**Q: Text editor tool: which parameter names come with `insert`? My handler reads `new_str` and finds nothing.**

`new_str` belongs to the `str_replace` command. For `insert`, the text arrives in `insert_text`. In the Claude API's text editor tool (`str_replace_based_edit_tool`), `insert` adds text at a specific place in a file and has four parameters. `command` must be `insert`, and `path` names the file to modify. `insert_line` is the line number after which the text goes, while `insert_text` is the text itself. A sample `input` that adds a comment after line 15:

```json
{
  "command": "insert",
  "path": "primes.py",
  "insert_line": 15,
  "insert_text": "# Prime list generation\n"
}
```

Have your handler read `insert_line` and `insert_text` whenever `command` equals `insert`.